**Reference files of business-pulse**

Business-pulse, the one-page snapshot skill in Anthropic's small-business plugin, relies on five reference files:

- `reference/data_sources.md` holds the exact mapping from connector tool to metric, with fallbacks.
- `reference/thresholds.md` sets the green, yellow and red cutoffs, which are tunable per owner.
- `reference/output_template.md` gives the exact markdown structure, marked "do not deviate."
- `reference/gotchas.md` lists known failure modes: QuickBooks states, Gmail auth and Slack write.
- `reference/v2_sources.md` maps added sources such as Shopify and the ledgers.